"About 9,000 tokens a case" is what the status note says for testing a meeting-notes app built on Claude. The number is an average of the app's own calls, yet a second model also reads and scores every set of notes, and recordings range from stand-ups to all-day workshops.

Two things are missing. In a model-graded eval, tokens per case means the app's input and output plus the input and output of the judge, the model doing the scoring. A mean alone also hides the spread. The Claude API skill's eval-building workflow measures the count from the `usage` in the rows of a pilot, a first trial run, and reports it as `min / median / max` per case.

The corrected note might read "3,500 / 11,000 / 48,000 tokens per case, judge included."